**A skill usage report for IT and admins on Team and Enterprise**

IT staff and admins at organizations with Team or Enterprise accounts are the listed audience for a beta analytics feature that Anthropic announced on October 26, 2026. It applies to the Slack surface, where it tracks how often Claude runs attached skills and which ones go unused. Anthropic calls the feature the Skills view, and it is part of Claude Tag analytics.